# Launch checklist: a Python service on Claude Platform on AWS with Sentry

This checklist covers a service that calls Claude Platform on AWS through the Anthropic Python SDK and uses Sentry's `httpx` integration.

**Dependencies**

- Install with `pip install "anthropic[aws]"`. The `AnthropicAWS` class is already part of the base `anthropic` package, and the `aws` extra adds what it depends on.
- If the service later adds a platform, expect the same arrangement. `AnthropicVertex`, `AnthropicBedrockMantle`, `AnthropicBedrock` and `AnthropicGoogleCloud` are in the base package too, and each needs a pip extra. The sixth class, `AnthropicFoundry` for Microsoft Foundry, needs none.

**Workspace**

- Record that `AnthropicAWS` is a beta client.
- Supply the workspace ID, either as `workspace_id` in the constructor or through the `ANTHROPIC_AWS_WORKSPACE_ID` environment variable.

**Startup order**

- The SDK's HTTP library is `httpx2`, a fork of `httpx`. Sentry's integration patches `httpx` itself, so it does not see SDK requests by default. The same is true of OpenTelemetry's `HTTPXClientInstrumentor`, `respx` and `pytest-httpx`.
- Call `httpx2.alias_httpx()` once at startup, ahead of every import of `httpx`.
- Review the reach of that call: `import httpx` then resolves to `httpx2` for the whole process, not only for the SDK.

An entry point that meets these items begins as follows, with the remaining imports placed after the alias call:

```python
import httpx2

httpx2.alias_httpx()

from anthropic import AnthropicAWS

client = AnthropicAWS(workspace_id="your-workspace-id")
```